**Does a 400 from the Compliance API mean my request is malformed?**

*I've checked my syntax three times and the Claude Compliance API still says 400 Bad Request. Should I keep retrying?*

Stop retrying the unchanged request. For this API, a 400 says the request was syntactically valid but was refused: the server rejected a parameter or a header, or the Compliance API isn't enabled for the organization. Read `error.message`, correct the cause it names, and resend.

Also inspect `error.details.error_code`. With `api_key_not_restricted_to_organization`, you need a new key. With `transcript_page_read_limit_exceeded`, a page of a very large session's transcript can't be read even though every parameter may be valid, and the same request should not be sent again.